`report.html` is the deliverable that a person reads after an eval run in the build-eval workflow of the claude-api skill, which measures a Claude-powered application. One of the skill's two report builders generates it from the eval's flow directory, `.claude/hillclimb/<flow>/`: the full viewer `build-report.mjs` or the lite builder `build-report-lite.mjs`, each run with `node` or `bun`. The user is shown this page, never the raw JSON that the runner wrote, and a hand-rolled HTML index is not a substitute for it.